Philosophy students submit essays to a tutoring site, and Claude responds with a critique of each argument. The developer has drafted four grading rubrics, and the instructors rejected all of them, saying that none captures whether the critique engages with the reasoning.

When a rubric is itself hard to write, a human spot-check may be the honest method. A handful of examples graded by a person may be worth more than a hundred graded by a model. Asking whether a legal brief demonstrates sound reasoning is a question of the same kind. The developer selects a small curated subset of essays with Claude's critiques and has an instructor grade them by hand. This has a cost that the team should acknowledge openly: because it depends on a person's time, it limits how often the eval can run.